**The AWS code prompt in "Claude with Amazon Bedrock"**

The Claude Academy course "Claude with Amazon Bedrock" teaches prompt evaluation through one example prompt that helps users write AWS-specific code. This prompt takes a user's description of a task and should return one of three output types: Python code, a JSON configuration, or a regular expression. Its key requirement concerns the form of the reply. Claude's response should hold only the requested code, without headers, footers, or explanations around it.